**Questions and answers for a team considering Claude for customer support**

*What does Anthropic say a Claude support agent does?*
Anthropic's customer support solutions page is headed "Build AI support agents with a more human touch." It states that Claude, with enhanced reasoning and a human-like tone, uses a company's internal knowledge to take relevant action across systems and tools. No specific model version is attached to that statement.

*Where would developers build the agent?*
They would use the Claude Developer Platform, which Anthropic calls "One platform to build, test, and iterate on your AI deployment." Three aids are named. Pre-built cookbooks and guides help developers build faster. The Workbench is for improving and evaluating prompts. Prompt caching is offered as a way to optimize for intelligence and cost.

*Has any customer described help from Anthropic itself?*
Nhung Ho, a Vice President of AI quoted on the page, called Anthropic's support exceptional and mentioned direct access to expert researchers. Ho credited the close partnership as instrumental in pushing output quality for their customers.

*What has been said about the conversations Claude can hold?*
According to Michael Griffiths, a Senior Director of Data Science, "Claude fundamentally changes what’s possible in automated customer care." Griffiths pointed to nuanced, context-aware conversations through secure enterprise channels as opening new possibilities for interaction between companies and customers.

*Does any testimonial address serving different customer segments?*
Varsha Mahadevan, a Senior Engineering Manager, stated an expectation: "We think Claude will help Coinbase build solutions for different customer segments and bring a billion customers to the crypto economy."